`the host has ended its input` is the reason a Claude Code mod's call is refused when a `claude -p` run or an Agent SDK session is ending and takes no more input. It appears, for example, after the SDK application ends its streaming input, or after stdin closes on a run started with `--input-format stream-json`. A retry returns the same reason, so the mod should stop making the call. If you start the run yourself, keep that input open next time until the mod has no more calls to make.